Test fixtures for a film-festival submission assistant cover one sequence only: the bucket is reported broken, then reported fixed. A reviewer asks whether other orders are possible and how soon the good news comes.

These are the customer-owned storage events of organization webhooks, in beta on the Claude API. `external_storage.recovered` usually arrives within minutes of the next daily check that the bucket passes, and since the check runs once a day, that can be a day or more after the repair.

Either event can be missed, so two more fixtures are needed:

* `external_storage.recovered` with no `external_storage.failed` before it.
* `external_storage.failed` twice in a row.

A handler passes both when it ignores the order: it returns `2xx`, gets the bucket named in `data.id`, and acts on `status.healthy`, the result of the latest check that reached one.